To get Claude looking at the right configuration file, a DevOps engineer has been pasting its full contents into every message. He tried typing `@` at the start of a new session running in the cloud, but no filenames showed up, so he went back to pasting.

In the **Code** tab of Claude Desktop, where Claude Code lives, an @mention does this job. Typing `@` followed by a filename adds that file to the conversation context:

```
Check @deploy.yaml for duplicated keys
```

His empty list has a simple cause. In a cloud session, `@` can list files only after the first message has been sent. When no files are listed, he should send the opening message without the file and then @mention it in the message that follows.